Kofi, a firmware developer, has three finished commits and a pile of half-done edits in his working folder. He wants feedback on the finished part today without comments on the experiments he has not yet committed.

The CodeRabbit plugin for Claude Code lets him choose what gets reviewed. Its review command, `/coderabbit:review`, supports different scopes, meaning the set of changes that a review covers. There are four: all changes, only committed changes, only uncommitted changes, or a comparison against a specific branch like main. Reviewing only committed changes suits Kofi today, since his experiments are uncommitted. Tomorrow he could review only the uncommitted edits, and before merging he could compare his work against main. The plugin requires the CodeRabbit CLI to be installed and authenticated first.